During code review at a furniture retailer, someone notices that the assembly-instructions agent's draft setup puts all its credentials in one Kubernetes Secret called `app-config`.

The self-hosted Claude Managed Agents server uses three Secrets, all in the `cma-server` namespace. `cma-server-db` carries the database password, `cma-server-keys` carries two generated keys, and `cma-server-upstream` carries the Claude API key for model calls. With the namespace created, and `secrets.env` defining `PG_PASSWORD` and `UPSTREAM_KEY`, the commands are:

```bash
source secrets.env
ENCRYPTION_KEY=$(openssl rand -base64 32)
kubectl -n cma-server create secret generic cma-server-db --from-env-file=/dev/stdin <<EOF
PGPASSWORD=$PG_PASSWORD
EOF
kubectl -n cma-server create secret generic cma-server-keys --from-env-file=/dev/stdin <<EOF
CMA_SERVER__API_KEY=$(openssl rand -hex 32)
CMA_STORE__CREDENTIALS_ENCRYPTION_KEY=$ENCRYPTION_KEY
EOF
kubectl -n cma-server create secret generic cma-server-upstream --from-env-file=/dev/stdin <<EOF
ANTHROPIC_API_KEY=$UPSTREAM_KEY
EOF
```

The two generated keys use different formats: `-hex 32` for the server's API key and `-base64 32` for the encryption key. The team keeps a copy of the encryption key outside the cluster, then deletes `secrets.env`.